**If my repo has its own `claude-security-guidance.md`, it replaces the one in my home directory, right?**

No, you get both. The security-guidance plugin for Claude Code reads its rule files from each location where one exists (user scope in `~/.claude/`, project scope in `.claude/`, and project local) and concatenates them. A project file therefore adds to your user-level file.

Watch the total size. The guidance, which is the plain-language checklist that the plugin's model-backed security reviews load, is capped at 8 KB combined across all locations, not 8 KB per file. The guidance is also additive only, so a line telling the reviewer to ignore a class of vulnerability won't suppress those findings.